An empty queue with no polling workers in a self-hosted Claude Managed Agents environment (beta) is reported like this:

```json
{
  "type": "work_queue_stats",
  "depth": 0,
  "pending": 0,
  "oldest_queued_at": null,
  "workers_polling": 0
}
```

A Python monitoring script obtains such an object by passing the environment's ID to the SDK's `work.stats` method, then reads values such as `stats.depth` and `stats.pending`.

```python
import os

import anthropic

client = anthropic.Anthropic()
stats = client.beta.environments.work.stats(os.environ["ANTHROPIC_ENVIRONMENT_ID"])
```